Nobody on the museum's ticketing team touched the pause control, yet the agent that writes the morning visitor forecast is on hold. A colleague had archived an environment the day before.

A scheduled deployment in Claude Managed Agents (beta, header `managed-agents-2026-04-01`) starts sessions on a cron schedule, and it pauses when session creation hits an unrecoverable error. The trigger records a failed deployment run and then pauses the deployment. An archived environment or vault has this effect, and so does an agent that references an archived subagent, which is logged as `error.type: "agent_archived_error"`.

The cause is visible on the deployment, since `paused_reason.error.type` mirrors the failed run's `error.type`. A pause made by a person shows `{"type": "manual"}` in `paused_reason` instead. The museum's failed run would carry an error like this:

```json
{
  "type": "environment_archived_error",
  "message": "environment `env_01abc` is archived"
}
```